Every morning, a contractor runs a small in-house command that prints the credential he uses for API access, then copies the output by hand so that Claude Code can use it. He would like to stop doing the copying.

The `apiKeyHelper` setting fits his routine. It has Claude Code generate the API credential with a command of his own, so the command he already runs can be the one the setting points to.

`apiKeyHelper` has the scope `Any file`. He can set it in his user file at `~/.claude/settings.json`, in a project's `.claude/settings.json`, or in `.claude/settings.local.json`. A client organization could also include the key in managed settings, which are the settings an organization deploys.